A consultancy's developer built a two-step pipeline. One request has Claude make slides, and a home-made script then tries to recolor them to match the firm's look. He would rather have the slide-making know-how and the firm's style rules at work in a single call.

Skills on the Claude API can be combined. A custom skill is one you uploaded yourself, and a pre-built skill is one Anthropic supplies, such as `pptx` for PowerPoint. The Claude Cookbook custom skills tutorial (October 15, 2025) lists both in the `container` parameter of one beta Messages request. In this Python SDK code, `client` is an `Anthropic` client and `brand_skill_id` is the ID returned when the brand skill was uploaded:

```python
response = client.beta.messages.create(
    model="claude-sonnet-5-5",
    max_tokens=4096,
    container={
        "skills": [
            {"type": "custom", "skill_id": brand_skill_id, "version": "latest"},
            {"type": "anthropic", "skill_id": "pptx", "version": "latest"},
        ]
    },
    tools=[{"type": "code_execution_20250825", "name": "code_execution"}],
    messages=[{"role": "user", "content": "Create a 3-slide PowerPoint presentation following our brand guidelines."}],
    betas=["code-execution-2025-08-25", "files-api-2025-04-14", "skills-2025-10-02"],
)
```